**External Storage can precede the bucket it describes**

An External Storage is Anthropic's record of your bucket in the Admin API, separate from the bucket itself. For customer-owned storage in Enterprise Frontier Safeguards (beta), that record can be made while the Amazon S3 bucket doesn't exist yet. The details that you register are then put to use by the Claude Console, which fills them into the setup file. That file still has to be obtained from the Console, even in a scripted setup.